**My Claude Desktop version runs the simulator pane fine. Isn't that enough for the iPhone Duo?**

*I'm well past v1.24012.0, which I thought was the minimum, so I assumed the Duo would just work.*

Version v1.24012.0 is only the minimum for the iOS Simulator pane itself, the public beta feature in Claude Code Desktop on macOS that shows your app in Apple's simulator beside the conversation. Testing on an iPhone Duo simulator needs a newer release: Claude Desktop v4.29.0 or later. Anything between those two versions meets the pane's requirement but not the iPhone Duo's. To update, choose **Claude > Check for Updates…** and then restart the app. The Duo also needs Xcode 27.1 or later with its iOS simulator runtime.